A setup checklist written by one developer doesn't match what a colleague sees. For the third workspace in a row, this one serving an internal budget-spreadsheet helper, the Claude Console demands an extra tick about health information, although the colleague already ticked it for the previous two.

This is expected for some organizations using Enterprise Frontier Safeguards (EFS), in beta on Claude Platform. If an organization with EFS access has both a Legacy Zero Data Retention (ZDR) arrangement and a Business Associate Agreement (BAA) with Anthropic, the Claude Console shows a required checkbox about protected health information (PHI). It appears each time EFS is turned on for a workspace, so add it to the checklist as a per-workspace step.

EFS is not a HIPAA-eligible service and isn't covered under the BAA. Don't send PHI to a workspace that uses EFS, and don't move a workspace that handles PHI to it.